**Q: What does `/add-commerce-flow` actually touch when I run it? I want to know what to look for in review.**

Expect three kinds of change. `/add-commerce-flow` belongs to the Claude Code plugin that ships with Claude for commerce, the open-source blueprint for shopping and merchant agents, and it adds a single flow to an agent that already exists. To do so, it:

1. Copies the skill for that flow.
2. Wires up the tools that the skill calls.
3. Writes the first eval cases for the flow.

A reviewer should therefore find a copied skill, tool wiring, and initial eval cases. If you have no agent yet, this is the wrong starting command, and `/scaffold-commerce-agent` is the one that creates a shopping agent, a merchant agent, or both.